A new data analyst, Tomás, joins a Claude Enterprise organization and starts using Claude Code before anyone has added him to a team group. His manager asks the administrator which managed configuration he is actually getting.

The answer depends on `rbac_group_order`. In `rbac_groups` mode, members who belong to no RBAC Group in `rbac_group_order` receive the default Claude Code managed settings. This covers Tomás, and it equally covers a member whose groups are all absent from `rbac_group_order`.

To see what the default contains, the administrator calls `GET /v1/organizations/claude_code/managed_settings/rbac_group_default` and reads the `settings` field. The call needs an organization-level Admin API key with the `read:claude_code_managed_settings` scope and the header `anthropic-beta: ce-claude-code-managed-settings-2026-10-06`. It is part of the Claude Code Managed Settings API, a beta offered only to Claude Enterprise organizations.